### Is every exported symbol in the Anthropic Go SDK safe to depend on?

**Question:** Poking around the Anthropic Go SDK, I found an exported identifier that isn't documented for outside use. It's capitalized, so it's public, so SemVer protects it until the next major release. Right?

**Answer:** Not necessarily. The package generally follows SemVer (semantic versioning, where breaking changes normally wait for a major version), but it makes an exception for exactly this case. Library internals that are technically public, yet not intended or documented for external use, can change in a backward-incompatible way in a minor release.

Being able to compile against a symbol therefore doesn't mean it will stay stable across minor upgrades. If you build on an internal like that, a minor bump may break your code.